Conversations that always begin from zero, output that varies with the person writing the prompt, and good techniques that stay with a team's best people are the three results Anthropic attributes to nonprofit teams stopping at chat with Claude. Anthropic says most nonprofit teams stop there, while granting that chat is the quickest route to something useful from Claude. This diagnosis comes from its on-demand webinar "Claude for Nonprofits: Moving Your Workflow Beyond Chat".